Server-managed settings, the JSON policy set at **Organization settings > Claude Code > Managed settings** on claude.ai, are the only managed settings that reach a Claude Code cloud session in an Anthropic-hosted environment. The session waits for them before it installs any plugins. MDM policies and managed settings files don't apply to it, because they stay on the user's machine. This describes Anthropic-hosted environments, not self-hosted ones.